Claude Science, now part of Claude, is set up by turning it on at claude.ai/science. Its predecessor, the closed Claude Science desktop app, was set up by installing it on macOS, Windows, or Linux. Team and Enterprise plans have one step that comes earlier: an Owner has to turn Claude Science on in **Organization settings > Claude Science**, found at claude.ai/admin-settings/claude-science.